The Claude data export for an individual account contains conversation data, the account's user data, and any voice recordings that the user has shared with Anthropic. Saved monthly recaps are included too, with some exceptions. Two things are missing from the export: the original files that the user uploaded, and the saved Personal Finance dashboard, which data exports don't yet cover.